Trellis, the Claude marketplace plugin for trial court litigators, has eight tools in its Search group (names prefixed `Search-`) for cases, documents, rulings and verdicts. The case tools are `Search-search_cases`, `Search-get_case` and `Search-get_case_complaints`. Documents are covered by `Search-search_documents` and `Search-get_document`, rulings by `Search-search_rulings` and `Search-get_ruling`, and verdicts by `Search-search_verdicts`.